**What do I need in place before requesting Amazon Bedrock ZDR access from the AWS CLI? I'd like to prepare the role once and get it right.**

To request zero data retention (ZDR) access for end customers by CLI, prepare three things:

- **CLI version:** AWS CLI 2.42.0 or later.
- **Role:** one in the account being set up that can run the setup commands and that holds both the `sts:GetWebIdentityToken` and `sts:TagGetWebIdentityToken` permissions.
- **Session time:** at least one hour remaining on your AWS session.

Because a full hour has to be left, the role itself must permit sessions that last longer than an hour. AWS's guide to trusted access programs has further detail.